**`handleVideoChange` effect in the Zoom plugin's React pattern**

`handleVideoChange` is the handler for other participants' video in the React pattern from the Zoom plugin's Video SDK Web reference. It lives in its own `useEffect` with dependencies `[client, stream]`, the SDK client and its media stream. Registered for `peer-video-state-change`, it attaches video on `'Start'` and detaches it for any other action. The effect's cleanup unregisters it with `client.off`.

```typescript
useEffect(() => {
  if (!client) return;

  const handleVideoChange = async (payload) => {
    const { action, userId } = payload;
    if (action === 'Start') {
      const element = await stream.attachVideo(userId, VideoQuality.Video_360P);
      // Append to appropriate container
    } else {
      await stream.detachVideo(userId);
    }
  };

  client.on('peer-video-state-change', handleVideoChange);
  return () => client.off('peer-video-state-change', handleVideoChange);
}, [client, stream]);
```